A Skill snippet is the short text that represents an untriggered Agent Skill in the context window, appended after the agent's core system prompt. The custom `pdf-processing` Skill (distinct from the pre-built `pdf` Skill) appears as:

```text
pdf-processing - Extract text and tables from PDF files, fill forms, merge documents. Use when working with PDF files or when the user mentions PDFs, forms, or document extraction.
```

Nothing else from the Skill is in context until it is triggered.